**I added a plugin marketplace while in Code, and now I can't see it anywhere else in Claude Desktop. The plugins don't show up in my chats either. 3P setup. What gives?**

That's how user-added marketplaces behave in Claude Desktop on third-party (3P). A marketplace, the source you install plugins from, stays in the part of the app where you added it, and there are two parts: **Code** and the rest of Claude Desktop. Since you added yours in **Code**, it remains there, and the plugins you install from it in **Code** load only in Code sessions. To use them in chats, add the marketplace and install the plugins outside **Code**, provided your administrator lets users add their own marketplaces.